**Q: During planning in the Claude Agent SDK, what happens when Claude runs a shell command that modifies something, or fetches an arbitrary website?**

In the `plan` permission mode, assuming no allow rule approves the call, it depends on auto mode's classifier review. With the review on, a shell command that isn't read-only goes to the classifier, which approves or refuses it without involving your `canUseTool` approval callback. Some critical-path removals are an exception to that routing. A `WebFetch` call to a domain that isn't a preapproved documentation domain goes to the classifier in the same way.

When the review is off or auto mode isn't available, these calls reach your callback. The review is on by default, and setting `useAutoModeDuringPlan` to `false` turns it off.